A developer building a rehearsal tool for a theater company must play media into a meeting from a Windows app. She wonders where the playback loop belongs and how it learns to quit.

The virtual camera and virtual microphone examples in the Zoom plugin for Claude (anthropics/knowledge-work-plugins), written for the Zoom Windows Meeting SDK, handle it alike. When the SDK calls `onStartSend` (video) or `onMicStartSend` (audio), the code launches the loop in a separate detached thread. When it calls `onStopSend` or `onMicStopSend`, the code sets a `running_` flag to false.

```cpp
void onStartSend() override {
    std::thread([this]() { PlayVideo(); }).detach();
}

void onStopSend() override {
    running_ = false;
}
```

The video loop's condition is `while (running_ && video_sender_)`, and the audio loop checks `audio_sender_` likewise. A null sender pointer therefore ends the loop too.